**Q: Our company accesses Claude through Microsoft Foundry. What does the Anthropic `ant` CLI need before it will use Foundry?**

First, run `ant` 2.6.0 or later. Then provide any one of three selectors: the `ANTHROPIC_FOUNDRY_API_KEY` environment variable, the `ANTHROPIC_FOUNDRY_AUTH_TOKEN` environment variable, or the `--foundry-resource` flag. Be careful with the similarly named variable `ANTHROPIC_FOUNDRY_RESOURCE`, because setting it alone does not select Foundry. Also remember that `ant` resolves credentials with the first match winning. An `ANTHROPIC_API_KEY`, an `ANTHROPIC_AUTH_TOKEN`, a named profile, Workload Identity Federation variables, or the Google Cloud and Claude Platform on AWS settings are all checked before the Foundry step and would be used ahead of it.